The macOS Meeting SDK versioning reference in the partner-built Zoom plugin for Claude has a group of notes on contradictions and drift. One of them says that the Zoom macOS Meeting SDK docs contain both top-level and nested paths for advanced features. The reference advises treating these paths as parallel ways of organizing the documentation and not as separate APIs.